**Converting a Claude link into a form**

After a back end changes its sign-in route to require `POST`, the anchor has to give way to a form. The route that was in `href` becomes the form's action. Logo and label carry over unchanged, and the existing CSS still applies. If the site's Content Security Policy includes `form-action`, the redirect target `https://auth.claude.com` joins that directive. The element that takes the anchor's place in Claude Platform OAuth (beta) is the following:

```html
<button type="submit" class="claude-button">
  <!-- Claude logo SVG -->
  Continue with Claude
</button>
```